**My request to the beta Claude Messages API was refused, and `stop_details.resumption` says `available_on_other_model`. What do I do with the token in there?**

That opaque `token` lets a different model take over the refused turn. Send the request to `POST /v1/messages` again with three changes: set `model` to a permitted fallback target of the model that refused, leave `fallbacks` out, and pass the token in `resumption`. The changed fields look like this:

```json
{
  "model": "<permitted fallback target>",
  "resumption": {"type": "enabled", "token": "..."}
}
```

The token expires 5 minutes after the refusal, so retry promptly. A refusal's `resumption` field is `null` when the original request did not enable `resumption`. When it is set, the refusal's `fallback_credit_token` and `fallback_has_prefill_claim` fields are `null`.